**Agent Skill directory layout**

An Agent Skill's directory is navigated by Claude like a filesystem, so paths, names and structure matter.

| Guideline | Use | Avoid |
|---|---|---|
| Forward slashes | `reference/guide.md` | backslashes |
| Descriptive file names | `form_validation_rules.md` | `doc2.md` |
| Organization by domain or feature | `reference/finance.md`, `reference/sales.md` | `docs/file1.md`, `docs/file2.md` |

After arranging the files, the author should test with real requests to verify that Claude can navigate the structure.